"AI Fluency for pK–12 educators," offered on Claude Academy, is divided into four parts:

- "Introduction and AI Fluency framework" has 3 lessons.
- "How AI works" has 1 lesson.
- "Using AI responsibly" has 3 lessons.
- "Putting it all together" has 1 lesson.

The two longer parts define AI Fluency and its four competencies and then apply them to everyday educator tasks.